**Naming workspaces in an AWS KMS key policy**

A developer behind a podcast transcription service on Claude Platform wants his AWS KMS key policy to list the specific workspaces that use the key. He is about to paste in the identifier he knows best, the one that begins with `wrkspc_`.

That is the wrong value. His key is part of customer-managed encryption keys (CMEK), where a key in AWS KMS wraps the data keys Anthropic uses to encrypt stored data. An AWS KMS key policy for CMEK can name workspaces, and it does so by compartment ID.

A compartment ID is the UUID that Anthropic gives each workspace for encryption. It is a separate identifier from the workspace ID. The shape is a quick check: a value starting with `wrkspc_` is a workspace ID, while the policy needs the workspace's compartment UUID.